**A declined Claude API request should come back as a 4xx, right? I added a status-code branch for that and it has never fired once.**

It never will, because a refusal isn't sent as an HTTP error. The Claude API answers a refused request with status 200, the same as a successful one, so exception handlers and automatic retries both let it pass. The signal is inside the response body: `stop_reason` is set to `"refusal"`. Your code has to look for that value itself, and it should do so before it touches `content`. In the Python SDK, the test is one line:

```python
if response.stop_reason == "refusal":
    print("This request was declined.")
```

Put this check on the success path, where the 200 responses arrive.